The Palo Alto Networks case study reports that Claude on Google Cloud cut onboarding time for new developers from months to weeks. It lists two further benefits for newcomers: they could understand complex codebases without extensive support from senior developers, and they could contribute to production code faster. The company was using Claude 3.5 Haiku for code completion and Claude 3.5 Sonnet for IDE code chat at that time.